**Q: If my MCP server exposes documents as resources, Claude decides when to pull them in, like a tool. Is that how it works?**

No. The `build-mcp-server` skill in the mcp-server-dev plugin lists Resources as triggered by the host app, not by Claude. They are for exposing docs, files or data as browsable context.

Prompts, another primitive (a building block that an MCP server can offer), have a different trigger. The user invokes them as slash commands to run canned workflows, and the skill's example is "/summarize-thread". The skill notes that most servers start with tools and never need the other primitives, but it says that knowing they exist prevents reinventing wheels.